The `pptx` Skill is Anthropic's pre-built Agent Skill for PowerPoint, one of the folders of instructions, scripts, and resources that extend Claude. In the Python SDK, a Messages API call names it in `container` with type `anthropic` and includes the code execution tool in `tools`. This request uses `claude-opus-5-6` and the `latest` version:

```python
client = anthropic.Anthropic()

response = client.messages.create(
    model="claude-opus-5-6",
    max_tokens=4096,
    container={
        "skills": [{"type": "anthropic", "skill_id": "pptx", "version": "latest"}]
    },
    messages=[
        {"role": "user", "content": "Create a presentation about renewable energy"}
    ],
    tools=[{"type": "code_execution_20250825", "name": "code_execution"}],
)
```